An enablement lead can see token counts, durations, and errors for her team's Claude sessions, but she can't see what was asked or answered, so she can't work out why some sessions go badly.

By default, the OpenTelemetry export of Claude Desktop on third-party (3P) includes session metadata but not message content. To include content, an administrator sets `otlpContentCapture` to an array of categories chosen from `userPrompts`, `assistantResponses`, `toolDetails`, `toolContent`, and `rawApiBodies`. A value for questions, answers, and tool inputs looks like this:

```json
["userPrompts", "assistantResponses", "toolDetails"]
```

The content goes only to the configured `otlpEndpoint`, the address of the organization's own collector, and Anthropic does not receive it. The `toolContent` category requires traces, and the export isn't a complete record of a session.